Eight days into a two-week sailing trip planner session, questions about the marina guide start returning errors. Nothing in the C# code has changed, and the saved identifier for the PDF is the same one that `claude-opus-5-6` requests carried all week.

The cause is in the upload. The developer had set `ExpiresInSeconds = 604800`, seven days, on the `FileUploadParams` given to `client.Files.Upload`. In the Claude Files API, a Messages API request that references an expired file fails. A block like this one stops working once the file's time is up:

```csharp
new DocumentBlockParam { Source = new FileDocumentSource { FileID = meta.ID } }
```

The expiry can't be changed after upload, so the fix is a fresh upload and its new ID. He also stores `meta.ExpiresAt` from the returned `FileMetadata` and compares it with the clock before each request. This uses the Anthropic C# SDK 12.41.0 or later, with no beta header.